**I already set my Claude preferences in the Excel add-in, so Word should pick them up automatically, right?**

They won't carry over. Instructions, the persistent preferences in Claude for Word, apply only to Word and are separate from any Instructions you set in Excel or PowerPoint. What you enter in Word likewise stays with Word.

To set them, open Settings in the Claude add-in sidebar in Word and fill in the Instructions field. Whatever you write there applies to every conversation in Word, so you enter it once instead of repeating it at the start of each chat. Claude for Word is available on Pro, Max, Team, and Enterprise plans.